`/dsar-response`, the skill in Anthropic's privacy-legal plugin that drafts responses to data subject access requests (DSARs), relies on answers from Part 3 of the plugin's cold-start interview. The interview asks about volume ("one a month or a hundred?"), about who handles requests (the user, or a support team with a runbook), and about which systems a DSAR touches. The systems list drives the skill's locate step, the handler determines who gets the runbook, and the SLA (service-level agreement) drives deadline calculations.